When Claude declined a request, Tomás's PHP service for a fiction-publishing site ran a hand-written retry routine. He wanted to replace it with something supported.

The Anthropic PHP SDK offers fallbacks in two forms. Server-side fallbacks on refusal were added in version 0.28.0 (2026-06-09), the release that also added `claude-mythos-5` and `claude-fable-5`. Not every API provider supports server-side fallbacks, so version 0.35.0 (2026-07-01) added a client-side fallbacks middleware, which does the work in the PHP client for those providers.

His choice depends on the provider: server-side fallbacks where they are supported, the client-side middleware where they are not. Version 0.40.0 (2026-07-24) extended both, adding a default option for server-side fallbacks and expanding the client-side fallback credit token types. Upgrading to 0.40.0 or later gives him all three additions.